The same screen-operating agent, which renews vehicle registrations for a car-rental fleet, is deployed twice: once on Amazon Bedrock and once on the Claude API. Both copies declare the earlier `computer_20251124` computer use tool. The team wants to try Claude Fable 5.2 this week without rebuilding the integration, and asks which copy can go first.

The Bedrock copy can. Amazon Bedrock is the only platform where Claude Fable 5.2 and Claude Mythos 5.2 accept `computer_20251124`. With Bedrock's InvokeModel API, the beta value goes in the request body's `anthropic_beta` array:

```json
"anthropic_beta": ["computer-use-2025-11-24"]
```

The Claude API copy, like a copy on any other platform, would get a 400 `invalid_request_error` from either model. It has to move to the `computer_toolset_20260801` toolset before its model changes.